Wei maintains an internal writing assistant. He runs a language model on his own hardware and also uses frontier models, and he wants some prompts to go to one and some to the other. He would also like a fallback, so that prompts move to a different model when the first one fails.

The ngrok plugin's listing in the Claude marketplace includes two requests for AI traffic. A user can ask Claude to "route AI prompts between local LLMs and frontier models," and to "failover prompts between frontier and open weight models." Routing covers Wei's wish to split prompts between his local large language model and the frontier ones. Failover, which means switching to an alternative when one option fails, covers his fallback, and the listing describes it as running between frontier and open weight models.